# Questions and answers: a staged code-review pipeline on Claude Sonnet 5

**What is a staged pipeline?** It splits review into a finding stage, where the model lists possible bugs, and a later stage that verifies, deduplicates, or ranks them.

**What should the finding stage be told?** Say outright that its job is coverage and that filtering happens elsewhere. Whenever a harness has such a later stage, Claude Sonnet 5 should be given that instruction explicitly.

**Is there recommended wording?** Yes, this prompt:

```text
Report every issue you find, including ones you are uncertain about or consider low-severity. Do not filter for importance or confidence at this stage - a separate verification step will do that. Your goal here is coverage: it is better to surface a finding that later gets filtered out than to silently drop a real bug. For each finding, include your confidence level and an estimated severity so a downstream filter can rank them.
```

**Why ask for confidence and severity?** Those two values give a downstream filter something to rank by, so the finding stage can report doubtful and minor issues without deciding their fate.

**Our verification stage is not built yet. Must we wait?** No. The prompt can be used with Claude Sonnet 5 even when no second step actually runs. Building that step is still worthwhile, since moving confidence filtering away from the finding step often helps.

**How do we know a prompt change worked?** Take a subset of your evals or test cases and iterate against it. Validate that recall (the share of real bugs reported) or F1 (which combines recall with precision) has improved.